# Three Ways of Working With Observability Data at Grafana

Anthropic's case study on Grafana Labs allows a comparison between manual work, single-prompt generative AI and the multi-agent Grafana Assistant, whose main models were Claude Sonnet 3.7 and Claude Haiku 3.

**Manual work.** Observability involves millions of daily data points. Under traditional approaches, writing queries, building dashboards and navigating complex workflows all required deep technical expertise, and that barrier often kept insights from the teams with the greatest need for them.

**Single-prompt generative AI.** Grafana first applied traditional methods to forecasting and outlier detection, then added generative features that summarized incidents automatically or explained flame graphs. Maurice Rochau, Senior Product Manager at Grafana Labs, said of these features, "These tasks were mostly single prompt, single action, single outcome." The team concluded that observability needed solutions able to join context with prompts, carry out multiple actions and drive several outcomes at once.

**Multi-agent assistance.** Grafana Assistant removes the query-writing step by generating PromQL and LogQL queries from natural language. Asked "What's the request latency for my checkout service?", it locates the relevant metrics and builds the query. It also goes past a single action. Prompted about a service issue, it works through logs and metrics, picks out errors, studies latency patterns, and delivers a root cause analysis with recommended actions. Complex tasks are split into logical steps, with reasoning and tool usage visible along the way.

**The reported difference.** Rochau said that "CTOs and CEOs can query their data like a seasoned SRE," meaning a Site Reliability Engineer. The case study described customers moving from reactive to proactive observability, where analysis and recommendations identify problems before they escalate instead of teams manually investigating issues as they arise.